Before printing anything, a home-brewing helper in Go runs every incoming piece through a filter function that decides whether it contains words. The app lets the SDK execute Claude's calls to a gravity-and-alcohol calculator, and its author suspects the filter is unnecessary.

It can go. With the beta streaming tool runner in the Claude API Go SDK, which builds each message and runs its tool calls, `event.Delta.Text` is empty unless the event is a text delta, an event carrying a new piece of reply text. Printing an empty string shows nothing, so the field can go straight to `fmt.Print`:

```go
runner := client.Beta.Messages.NewToolRunnerStreaming(tools, anthropic.BetaToolRunnerParams{BetaMessageNewParams: params, MaxIterations: 5})
for events, err := range runner.AllStreaming(ctx) {
    if err != nil { log.Fatal(err) }
    for event, err := range events {
        if err != nil { log.Fatal(err) }
        fmt.Print(event.Delta.Text) // empty unless the event is a text delta
    }
}
```

The `err` checks in both loops stay in place.